**`KeyError: 'has_more'` at three in the morning**

The overnight Python importer at a furniture manufacturer has paged through users and projects for weeks. The night that sessions are added, it crashes while looking for the field that says whether more results remain.

Most Claude Compliance API pagination loops finish when `has_more` is `false`. The session endpoints are the exception: they return no `has_more` at all, and a `next_page` of `null` marks their last page. With `body` as the parsed JSON response, a stop check that handles both cases looks like this:

```python
def is_last_page(body):
    if "has_more" in body:
        return body["has_more"] is False
    return body["next_page"] is None
```

The second branch covers local sessions (run on users' machines), remote sessions (run in the cloud) and session messages. Until it returns true, the importer passes `next_page` unchanged as the `page` parameter of the following request.